Clarity AI's plugin for Claude bases its simulated Article classifications on two inputs. One is Clarity AI's regulatory disclosure data, and the other is Clarity AI's proprietary modelling of the European Commission's November 2025 proposal for SFDR 2.0. Because the modelling covers a proposal, the classifications simulate a proposed framework and do not reflect final rules.